`Content-Type` tells `auth.claude.com` how a Claude Platform OAuth (beta) request body is encoded, and it has to match the body. The pushed authorization request (PAR), token, and revocation endpoints take either JSON or form encoding:

```
Content-Type: application/x-www-form-urlencoded
```

Credentials go in that body. If they appear in the URL query string, `auth.claude.com` rejects them. Leave out any HTTP Basic `Authorization` header too: no credentials are read from it, and its presence can lead the PAR endpoint to refuse the request.